**What `type` string gives a Claude Managed Agents agent the built-in tools?**

Use `agent_toolset_20260401`. One entry of that type in the `tools` array of `POST /v1/agents` adds the built-in agent toolset, which includes tools such as `bash`, `web_fetch` and `web_search`. The request is raw HTTP with the beta header `anthropic-beta: managed-agents-2026-04-01`.

The entry accepts two more fields. `default_config` is an object of settings for the toolset's tools as a group, and `configs` is an array of settings for individual tools:

```json
{
  "type": "agent_toolset_20260401",
  "default_config": { "enabled": true, "permission_policy": { "type": "auto" } },
  "configs": [
    { "name": "web_fetch", "enabled": false },
    { "name": "web_search", "enabled": false }
  ]
}
```

Copy the date suffix exactly: the toolset type ends in `20260401`, without the hyphens that the beta header has.